A draft architecture diagram for a state-fair vendor directory has two notes on its Claude box: "runs on Anthropic infrastructure" and "inference stays in the US." The developer reviewing it needs to turn those notes into deployment settings in Microsoft Foundry.

The two notes can't be met by one deployment setting, so the first has to change. Keeping Claude inference within the United States is done with a US Data Zone Standard deployment, and that type exists only for deployments hosted on Azure. Hosted on Anthropic offers Global Standard only.

In the new Foundry portal, the developer chooses a model hosted on Azure, selects **Deploy** and **Custom settings**, picks the **Model version** labeled for Azure hosting, and sets **Region scope** to **Data Zone**. The other **Region scope** value is **Global**.